**Monitor watches and their deadline in Claude Code**

Monitor watches in Claude Code were changed in version 2.1.271, released September 14, 2026, so that every watch had a deadline. The maximum was 30 minutes, and in single-prompt `-p` runs it was 10 minutes. Watches notified Claude to re-arm them. This behavior replaced the `persistent` option, which had allowed a watch with no timeout.